**LLM gateways and proxies under the auto mode change**

An LLM gateway or proxy, which carries requests to a model and returns the responses, has to meet two conditions for Claude's auto mode to keep working after February 16, 2027. It must pass requests and responses through unchanged, and it must route them to a Claude model. Anthropic set out these conditions on December 18, 2026, when it announced that auto mode will require server-side safety checks from February 16, 2027, and it points gateway users to its gateway guide.